**ForceAI PineSMITH and the Claude Compliance API**

PineSMITH, a product of ForceAI Security, integrates with Anthropic's Claude Compliance API, the API that security and compliance platforms use to monitor Claude. It provides enterprise visibility into Claude activity, users, chats, files, projects, governance events, and audit-ready compliance data. A ForceAI Security setup guide covers the connection. Claude Enterprise plans and Claude Platform customers can use the Compliance API, but conversation content is not available through it for Claude Platform.